**Q: Got `overloaded_error` in a stream. Meaning?**

It is an error event that a Claude API streaming response can send during periods of high usage. Its counterpart in a non-streaming context is HTTP status code 529. If your application makes both kinds of call, account for the condition in both forms: watch for the `overloaded_error` event when you read a streamed response, and for HTTP 529 when you make a request without streaming. The mapping between the event and the status code comes from the Claude documentation used as the knowledge base in the Claude Cookbook guide "Retrieval augmented generation", published July 2, 2024.